**WorktreeCreate HTTP hook response**

A WorktreeCreate hook with `type: "http"` receives its input from Claude Code as a POST request body and returns the location of the new worktree in the response body. The path goes in `worktreePath`, nested in `hookSpecificOutput` together with a `hookEventName` of `"WorktreeCreate"`:

```json
{
  "hookSpecificOutput": {
    "hookEventName": "WorktreeCreate",
    "worktreePath": "/absolute/path"
  }
}
```

Claude Code uses the returned path as the working directory for the isolated session.